Automatic Cloud Run Functions upgrades through infrastructure integration, and UI implementation that follows design systems more closely, were planned next steps when Anthropic published its customer story on Classmethod. Library updates and detailed design generation, described as development-adjacent tasks, were also intended uses, along with exploring sub-agents for more automation. These were the Japanese cloud integrator's intentions for Claude Code rather than finished results.